A freelance contractor joins a client project that uses Endor Labs. He may have installed the vendor's command-line tool on this machine during an earlier job, but he cannot remember, and he wants to know what will happen step by step if he lets Claude Code handle the onboarding.

The Endor Labs Agent Kit plugin for Claude Code includes a setup skill that walks through the full onboarding flow for endorctl, the Endor Labs CLI. The steps are:

1. It checks for an existing endorctl installation.
2. It downloads endorctl automatically if it is missing.
3. It collects the user's Endor Labs namespace.
4. It authenticates.
5. It runs security scans.

Because the check for an existing installation comes first, the contractor does not need to work out beforehand whether endorctl is present. He will need to supply his Endor Labs namespace.